**`web_search` and `web_fetch` sit outside your network rules**

`web_search` and `web_fetch` execute on Anthropic's servers, whether the Claude Managed Agents (beta) environment is `cloud` or `self_hosted`. In a self-hosted setup, your VPC or firewall decides what the sandbox itself can reach, such as a download started from bash, but it never sees the requests of these two tools. Control them in the agent toolset instead. Either tool can be turned off, or restricted individually with `allowed_domains` or `blocked_domains`.